**How to keep a path parameter inside its root in a local MCP server**

The security reference of the `build-mcpb` skill (`local-security.md`, in Anthropic's `mcp-server-dev` plugin) names path traversal as the #1 bug in local MCP servers. Path traversal happens when a supplied path escapes the directory it was meant to stay in. These steps follow the reference's fix, which is to resolve the path and check containment.

1. Do not rely on a substring test. A check of only `String.includes("..")` misses escapes that are encoded or that go through symlinks.

2. Resolve the supplied path against the root. According to the reference, `resolve` from `node:path` normalizes `..`, symlink segments and similar.

3. Compute the path relative to the root. `relative` shows whether the result has left the root, so throw when the relative path begins with `..` or is absolute.

```typescript
import { resolve, relative, isAbsolute } from "node:path";

function safeJoin(root: string, userPath: string): string {
  const full = resolve(root, userPath);
  const rel = relative(root, full);
  if (rel.startsWith("..") || isAbsolute(rel)) {
    throw new Error(`Path escapes root: ${userPath}`);
  }
  return full;
}
```

4. In Python, use `pathlib`, where `resolve()` and `is_relative_to` do the same job and a failure raises `ValueError`.

```python
from pathlib import Path

def safe_join(root: Path, user_path: str) -> Path:
    full = (root / user_path).resolve()
    if not full.is_relative_to(root.resolve()):
        raise ValueError(f"Path escapes root: {user_path}")
    return full
```

5. Route every path parameter through the check, which is the first item on the reference's pre-shipping checklist. The last item on that list is testing with adversarial inputs, and `../../etc/passwd` is its example of a hostile path, alongside `; rm -rf ~` and a 10GB file.